For quick questions such as store hours, a furniture retailer's help bot carries the prompt line "answer directly without deliberating." After the move from Claude Fable 5.1 to Claude Fable 5.2, those simple replies take longer and cost more.

The setting to change is effort, the parameter that controls thinking depth, with the levels `low`, `medium`, `high`, `xhigh`, and `max`. Claude Fable 5.1 usually obeys a line like that one. When Anthropic tested Claude Fable 5.2, the same kind of line did not stop it from thinking at `medium` effort or higher. From `high` upward, Claude Fable 5.2 thinks ahead of nearly every reply, and `high` is the API default. When easy requests run too slow or too expensive, the fix is to send those turns at a lower effort level.